**Q: I ran into `x-fastmcp-wrap-result` while working with a Python MCP server. What is it for?**

A: It's a custom extension from FastMCP, one of the most popular Python SDKs for the Model Context Protocol (MCP). According to MCP proposal SEP-2106 (created 2026-01-06, Final), FastMCP used it to work around the rule that tool outputs had to be objects. A `_WrappedResult` dataclass wrapped non-object returns, and `x-fastmcp-wrap-result` enabled client-side unwrapping. Both SDK and client needed matching wrap/unwrap logic. FastMCP also acknowledged the limitation in an error:

```python
raise ValueError(
    f"Output schemas must represent object types due to MCP spec limitations."
)
```

SEP-2106 cited these workarounds as evidence of the friction it set out to eliminate by letting `outputSchema` be any valid JSON Schema 2020-12 object.